**Q: Which compliance activity type should I watch to know when an MCP server's configuration gets edited?**

Watch `mcp_server_updated`. In Anthropic's Compliance API it is returned as a `McpServerUpdated` object and records that an MCP server's configuration was updated. To list only these activities:

```
GET /v1/compliance/activities?activity_types[]=mcp_server_updated
```

The object includes `actor`, `mcp_server_id` and `mcp_server_name`. Related events have their own types: `mcp_server_created` when a server is added to the organization, `mcp_server_deleted` when one is removed, and `mcp_server_managed_auth_updated` when its enterprise managed authorization (auto-connect) settings are set, changed or cleared.